**Reading the combined extractions in the "Using Haiku as a sub-agent" recipe**

The Claude Cookbook recipe "Using Haiku as a sub-agent", published March 13, 2024, analyzes Apple's 2023 financial earnings reports in two stages. Claude Haiku 5.5 (`claude-haiku-5-5`) serves as the sub-agent, a model call that extracts relevant information from an earnings release PDF. Claude Opus 5.5 then answers the user's question and creates a matplotlib graph to go with the answer.

In the recipe's sample run, the extractions appear back to back, and each one sits inside an XML tag whose attribute names the quarter. A shortened outline looks like this:

```
<info quarter="Q2"># Apple Inc. – Q2 FY2023 Earnings Document Analysis
...</info>
<info quarter="Q1"># Apple Inc. Earnings Extract – Q1 FY2023
...
```

Because of the tag, a figure such as $94,836 million can be traced to the Q2 document and $117,154 million to the Q1 document.

Inside each tag is a Markdown report with numbered sections. Among them are Document Identification, Total Net Sales for the Quarter, Net Sales by Category, Net Sales by Reportable Segment and Key Contributors to Changes in Net Sales.

The numeric sections are Markdown tables that Claude Haiku 5.5 produced from table-heavy PDFs. Each table sets the current quarter beside the same quarter of the prior year and adds a $ Change column and a % Change column. The Q2 FY2023 report goes further and includes six-month year-to-date tables. One of them shows total net sales of $211,990 million for the six months ended April 1, 2023, against $221,223 million a year earlier.